To extend Claude with your own instructions and helper code through the API, start from an ordinary folder. Put a Markdown file named `SKILL.md` at the top, give it YAML frontmatter with two fields, `name` and `description`, and add whatever scripts or resources the work needs next to it. Uploading the folder is what makes it usable in the workspace. On Claude Platform this directory is called a Skill bundle, and it defines a custom Agent Skill.